**Claude Ship and Its Three Agents**

Claude Ship is an Anthropic product that helps automate pull requests on GitHub. Its work begins after a pull request opens, and it runs only in the repositories where it has been turned on. This separates it from Claude Code, which helps a developer write code. A team can use Claude Ship without using Claude Code.

Three agents share the work, and they can act whether a person or a coding agent wrote the change.

Code Review looks for bugs that can break production, and it uses multiple agents to do so. Each finding that it posts takes a few sentences to state the problem, the trigger and the fix, and carries one of three ranks: Important, Nit or Pre-existing.

PR Steward, which is in beta, works on fixes. It takes on review feedback, failing checks and merge conflicts in the cloud, so review does not have to wait until a developer comes back. By design it leaves approving and merging to the team. Anthropic advises using branch protection to require the approvals a team wants before anything merges.

Claude Approvals, also in beta, follows a policy that the team writes as a file in its repository. That file states which changes need a person, how many people, and whether Claude's approval counts. Claude can approve routine changes where the policy permits it, and riskier changes can wait for the people the team names.

Anthropic attaches a warning to the whole product: Claude Ship uses AI and may miss bugs, security vulnerabilities or other issues.